**We archived a workspace last month and I forgot to put it on our telemetry destination's list beforehand. Can I still add it through the Claude API?**

No. An archived workspace that isn't already on a telemetry destination's workspace list can't be added with the Claude API's Add a Telemetry Destination Workspace endpoint, `POST /v1/organizations/telemetry_destinations/{destination_id}/workspaces/{workspace_id}`. The workspace list is the set of workspaces that the destination either covers (under `include`) or leaves out (under `exclude`).

The restriction applies when two things are both true: the workspace is archived, and it has no entry on that destination's list yet. Yours meets both conditions. If you loop over all of your organization's workspaces to fill a list, skip the archived ones that aren't already listed.